To save time, a language school's developer plans to push a freshly signed certificate to the servers now and ask an administrator to register the signer tomorrow. The certificate is for the MCP tunnel in Claude Enterprise that connects Claude to the school's lesson planner.

That order breaks the connection. Requests through the tunnel fail unless the certificate authority (CA), the signer behind the server certificate, is active on the tunnel. The CA has to be added before any certificate from it is deployed.

The working sequence is:

1. An Owner adds `ca.crt` with **Add certificate** on the tunnel's page.
2. The developer compares the file's SHA-256 fingerprint with the one in the new row.
3. The developer waits 1 minute, because a new CA can take time to apply.
4. The developer checks the server certificate and then deploys it.